A sticky note on Tomasz's monitor lists the key combinations he keeps forgetting while drafting grant applications, and it has run out of room. He writes in Claude Docs, which carries its own reference of keyboard shortcuts, so the note is unnecessary. With focus anywhere inside a doc, he presses Cmd+/ on his Mac and the shortcut list opens. On the Windows machine at the library where he volunteers, the same list appears with Ctrl+/. The ? key is also listed as a way to open it on both platforms. The condition to remember is focus: it has to be somewhere inside the doc when he presses the keys.